The SDK's own retries for a Claude API request, where there are any, are already exhausted at the moment an error-handling branch executes: the error is passed to application code only after they have failed. Error events follow a different rule. An error event is an error that the API sends inside a stream that has already started, and the SDK makes no retry of that request.